**Q: Why can Claude find my saved portfolio in BlackRock Advisor Center but not my client's household?**

The `portfolio-rebalance-review` skill in the Claude for Financial Advisors plugin explains the split. Portfolios and households saved in Advisor Center, whether the advisor built them there or an earlier session did, are readable over MCP (Model Context Protocol). Accounts synced from the custodian are not readable that way and don't appear in those listings. The word "household" also means something different in Advisor Center: it is a grouping of saved portfolios, not the client household your CRM knows. So a saved portfolio can be found by name, while a client household can't be resolved there.